A dental-supply distributor has an agent that looks up orders on an internal server. A teammate repoints that server's hostname at a public demo machine, and the agent's calls stop arriving.

The deployment uses MCP tunnels on Claude Platform (research preview), where a proxy forwards requests to the upstream MCP server, the server that hosts the tools. To protect against server-side request forgery (SSRF), that proxy dials only the RFC1918 private ranges by default: `10.0.0.0/8`, `172.16.0.0/12` and `192.168.0.0/16`. A public address belongs to none of them, so the proxy refuses it and logs:

```text
IP validation failed: <ip> is not a private address
```

The message means that the upstream hostname resolved outside the permitted set. Pointing the name back at the private machine resolves this case. Had the new address been legitimate, the remedy would be an entry in `upstream.allowed_ips`.